**`--overlap` on `axt-verify`: what does it control?**

It sets how far back `axt-verify run` re-reads the Activity Feed when verifying the Access Transparency transparency log (in beta). After the checkpoint checks, `run` pages through Access Transparency events starting 7 days, by `created_at`, before the newest event that the previous run read. For each event it rebuilds the leaves, which are the event's entries in the log, and verifies an inclusion proof against them.

Seven days is longer than the feed's 2-business-day delivery time, so late or out-of-order events still fall inside a later run's window. `--overlap` changes that duration if you need to. The window also sets a limit: `run` re-checks recently served events only, not your whole history.